**Moving Claude Code managed settings into the Enterprise Admin Console**

Moving managed settings into the Enterprise Admin Console means going through the organization's `managed-settings.json`, MDM profile, or registry policy and entering each Claude Code setting where the console keeps it. The move comes first, and removal from developers' computers comes later, after sign-in from Claude Code is turned on. Fields on the **Desktop 3P** pages apply to Claude Desktop too, so the admin checks that every value also works there. An organization whose computers have no Claude Code managed settings skips this work.